**Q: We got Not approved. Can I just fix things and resubmit, like an app store?**

No. Once Anthropic returns a **Not approved** result for a Linked billing app in the Claude Platform OAuth beta, you can't publish that app again yourself. Testing carries on, though. The test users who linked their organizations keep their connections, and you can still add people to the **Test users** list or remove them, just as you could while the status was **In review**. Take care with removals: removing a test user ends every connection to your app that the person approved. Testing also still uses real money, charged to each test user's organization for the requests that you bill to it.